**`values.yaml`, `mcp-tunnel` and the deployment directory as tunnel defaults**

`values.yaml` and the name `mcp-tunnel` are what Helm commands for a Claude Enterprise MCP tunnel assume, and the install's deployment directory is where Docker Compose commands run. These defaults hold unless a step says otherwise. Two adjustments go with them. An install with another install name substitutes that name for `mcp-tunnel` in each step and command, linked procedures included. Argo CD and `kubectl apply` (including Kustomize) installs use the Helm instructions wherever their own tool has none.